Usage credits for the Claude API are a form of prepaid billing. A Claude Console organization purchases the credits up front, they are added to its balance, and API use comes afterward. Monthly invoicing is a different arrangement, and an organization that needs it should contact Anthropic for further information.